A session in Claude Managed Agents (beta) has consumed $3 of list cost under a $5 cap. Amounts are in cents, so the cap reads "500". Lowering it to "400" is allowed, as is raising it to "1000", since each exceeds the $3 already consumed. A value of "300" or less does not qualify. The cap can also be dropped by sending `null`, though a cap removed that way can never be restored on this session. All of these changes go through the `budget` field of UpdateSession, `POST /v1/sessions/{session_id}`.